**Nested skills (MCP Skills extension)**

A nested skill has its own `SKILL.md` that can be reached as supporting content of another skill. Under the MCP Skills extension (`io.modelcontextprotocol/skills`), hosts MUST obtain fresh user consent before activating one. Reading the nested skill's `SKILL.md` as supporting content is a plain read: it activates neither the skill nor its frontmatter.